Before a design review, an engineering lead at a recruiting software company has to sketch how interview scheduling will reach Zoom and where each recruiter's credentials will live.

The guide "Building a SaaS App with Zoom OAuth Integration", part of the partner-built Zoom plugin for Claude in Anthropic's knowledge-work-plugins repository, gives this layout:

```
User Browser → Your SaaS App → Zoom OAuth → Zoom APIs
                 ↓
           Database (user tokens)
```

Requests begin in the user's browser and go to the SaaS app. From there the flow continues to Zoom OAuth, where the user's authorization happens, and then to the Zoom APIs. The branch below the app shows that the SaaS app keeps each user's tokens in its own database. For the recruiting product, that means storing Zoom tokens per recruiter, since authorization in this design is per user.